**Briefing: What `crm-autopilot` Reads on a HubSpot Deal**

**Subject.** The `crm-autopilot` skill ships in Anthropic's Small Business plugin. This briefing covers the HubSpot deal data that it reads on its cleanup and resolution paths, and what it may do with the findings.

**Staleness.** The skill detects stale deals with `notes_last_updated`. The skill's reference file, `hubspot-fields.md`, states that this property is HubSpot's "Last Activity Date" on the deal object. The same file warns that no `hs_lastactivitydate` property exists and tells the skill not to look for one.

**Matching.** Two reads connect a deal to recent conversations. The skill compares `dealname` with the topic of an email or meeting using a fuzzy, or approximate, match, and it displays that name to the user. It checks the deal's associated contacts to see whether people from recent emails or meetings are on the deal.

**Accuracy checks.** During cleanup, an outdated `closedate` gets flagged, and so does an `amount` that a recent email or meeting implies has changed. The skill reads `hs_next_step` and proposes updates to it. A discrepancy in `dealstage` is flagged, but the stage itself is never changed. The value of `hubspot_owner_id` is shown to the user and left as it is.

**What can be written.** Deal writes happen on the cleanup path only. The skill proposes new values for `hs_next_step`, `closedate` and `amount`, and it proposes adding missing deal participants as associated contacts. Each of these is written only after the user approves it.